**Q: Can a bad MCP server trick Claude into doing things I never asked for? Or does Claude block all of that?**

It can try, and you shouldn't count on every attempt being blocked. A malicious MCP (Model Context Protocol) server may include hidden instructions meant to make Claude perform unintended actions, an attack called prompt injection. Claude has built-in protections that attempt to block these attacks, but they don't replace your own attention. When you use a custom connector, which links Claude to a remote MCP server, watch the tool inputs and outputs: what Claude sends to each tool and what comes back. Also connect Claude only to servers you trust, meaning ones built and hosted by organizations and applications you trust.